The no-code workflow builder used by a chain of climbing gyms stores a fixed API key per connection and has no way to send an access token. The gym's developer wants it to add staff to a Claude workspace, and so far has been doing each addition by hand.

Adding a workspace member (`POST /v1/organizations/workspaces/{workspace_id}/members`) is one of the Admin API's sensitive actions, which no API key can perform by default in a Claude Console organization. An exception is meant for two cases: a tool that can't send an access token, and an automated job that has to manage admins. The workflow builder is the first case.

An admin grants it by turning on **Allow API keys to perform sensitive actions** on the Security page in the Claude Console. The cost is that a person who finds a leaked key could perform sensitive actions too. The admin should turn it off once nothing needs it.